`client.beta` is the namespace in the Anthropic Python SDK that holds the Claude Managed Agents calls used with async tools. Managed Agents is in beta, with the beta header `managed-agents-2026-04-01`, and async tools are one of its features. Three methods do most of the work: `client.beta.agents.create` makes an agent, `client.beta.sessions.events.send` posts events to a session, and `client.beta.sessions.events.stream` reads a session's events.

```python
from anthropic import Anthropic

client = Anthropic()

session_id = "sesn_..."

with client.beta.sessions.events.stream(session_id) as stream:
    for event in stream:
        print(event.type)
```